`/v1/messages` with the `code_execution` tool is the applicable endpoint for the data handling terms of programmatic tool calling, the Claude Platform feature in which code written by Claude invokes your tools. Three terms attach to it: the feature is not eligible for zero data retention (ZDR), it is not HIPAA eligible, and data is retained for up to 30 days. Programmatic tool calling needs tool version `code_execution_20260120` or later.